A mobile team's backend developer is writing a Claude Code setup command with two prompts. In one, people may want several add-ons at once. In the other, they must settle on a single way of signing users in. He needs the prompts to behave differently.

The `multiSelect` parameter of the AskUserQuestion tool controls this. According to the interactive-commands reference in the plugin-dev plugin's command-development skill (anthropics/claude-plugins-official), `multiSelect: true` suits a features question, where the user can select any combination: none, some or all.

```markdown
Question: "Which features do you want to enable?"
Header: "Features"
multiSelect: true  // Allow selecting multiple
```

Mutually exclusive choices should not use it, because only one answer makes sense:

```markdown
Question: "Which authentication method?"
multiSelect: false  // Only one auth method makes sense
```

He sets `true` on the add-ons prompt and `false` on the sign-in prompt.